**Claude Community Events: formats and cities**

Claude Community Events, hosted by Claude Community Ambassadors, come in several formats. The Claude Community page listed these:

- Claude Coworking Day, in Barcelona
- Claude Meetup, in Kagoshima and in Sendai
- Claude & Coffee (Women in Tech) / Holiday Edition, in Barcelona
- Claude Workshop titled "Claude AI for Creators and Filmmakers", in Bhopal
- Claude Demo Night, in Fukuoka
- Claude for Everyone, in Bangalore
- a workshop titled "Make More Time To Be Human Using Claude", in Halifax